Where is a given Claude Platform feature available, and what job is it meant to do? Both answers are kept in a single list that runs across the platform's features, giving purpose and availability for each entry. A developer who is weighing several features can compare them there. The list is the Features Overview page, and its Markdown form can be fetched like this:

```bash
curl https://platform.claude.com/docs/en/build-with-claude/overview.md
```